Marcus, a startup founder, reads plans on his phone between meetings. The last one showed an entire application window to illustrate one new button, and he could not make out the button.

The blocks reference of the html-plan plugin gives a rule for `doc-mock`, the element that shows a UI mockup as real HTML scaled to fit the column. A mock should draw the smallest region that makes the point: one card, one menu, one row. It should use a design width `w` of 480 or less with `frame="none"`, and it then stays readable on a phone. An opening tag such as `<doc-mock frame="none" w="440">` follows the rule.

A full window is an overview only. An author who really wants one adds the `thumbnail` attribute to say that it is intended.